A developer-tools team already starts Claude Code through an in-house wrapper program and wants coding sessions opened from the desktop app to go through it as well.

Claude Desktop on 3P (third-party deployments) supports this with the boolean key `claudeCodeProcessWrapperEnabled`, labeled "Use Claude Code's corporate launcher" and available since version 2.7032.0. When it is on, the app starts Claude Code through the launcher named by `processWrapper` in Claude Code's managed settings. The name is read from the device's managed settings; server-managed settings are not consulted for it. For SSH sessions to Linux or macOS, the host's managed-settings files supply it.

The team should not expect full coverage. Sessions on a Windows device or in WSL skip the launcher, as do tasks, connection tests and title generation. The launcher should also supply a credential such as `ANTHROPIC_AUTH_TOKEN`, or replies can fail.